**I removed Claude Desktop's automatic copy and expected everything to be gone, but a scheduled task ran this morning. Shouldn't Remove have deleted it?**

No. In Claude Desktop on third-party (3P), the **Remove** button under **Import history** in **Settings > Import & export** deletes the sessions copied from an earlier third-party configuration and the projects copied with them. Four kinds of copied items stay: scheduled tasks, live artifacts, designs, and slide decks.

Pay attention to scheduled tasks in the Claude tab that belonged to one of the removed projects. Such a task goes on running, but it no longer has that project's description and memory. You'll see an **Unlink** button on the task's page.